**Reading a Claude Code feature variable: defaults and accepted values**

A Claude Code environment variable with `ENABLE` or `EXPERIMENTAL` in its name does not always work as a plain switch set to `1`. Its meaning depends on the feature's default and on the values it accepts.

The simplest pattern is the opt-in. Agent teams are an experimental feature that stays disabled until `CLAUDE_CODE_EXPERIMENTAL_AGENT_TEAMS` is set to `1`.

Code Mode, also experimental, gives both values a role. `CLAUDE_CODE_EXPERIMENTAL_CODE_MODE=1` starts sessions in Code Mode, subject to version and account requirements. A `0` keeps it off, and an administrator who places `0` in managed settings blocks it for the organization. Placement matters, because the variable doesn't count in every settings file.

`CLAUDE_CODE_ENABLE_TASKS` is a selector. In sessions that have task-tracking tools, Claude Code provides `TaskCreate`, `TaskUpdate`, `TaskGet` and `TaskList` by default. Setting the variable to `0` does not remove task tracking; it replaces those four Task tools with the legacy `TodoWrite` tool.

`CLAUDE_CODE_ENABLE_PROMPT_SUGGESTION` uses the words `false` and `true`. Prompt suggestions are the grayed-out predictions shown in the prompt input, and `false` switches them off. The **Prompt suggestions** toggle in `/config` writes the `promptSuggestionEnabled` setting, but the variable wins over that setting. The value `true` has its own effect: Claude Code pauses suggestions while an account is close to or at its usage limit, and `true` holds off the pause until the limit is actually reached.

```bash
export CLAUDE_CODE_EXPERIMENTAL_AGENT_TEAMS=1
export CLAUDE_CODE_ENABLE_TASKS=0
export CLAUDE_CODE_ENABLE_PROMPT_SUGGESTION=true
claude
```

This session has agent teams enabled, uses `TodoWrite` if its model has task tracking, and keeps suggestions unpaused as usage nears the limit.